A developer maintains a .NET console tool for a small game studio and wants it to suggest names for new characters. He has started assembling JSON strings by hand and posting them with his own HTTP code, and he would like typed objects instead.

The Anthropic C# SDK provides them. The `Anthropic` namespace supplies `AnthropicClient`, and `Anthropic.Models.Messages` supplies the request types. A request is one awaited call to `client.Messages.Create` with a `MessageCreateParams`, which sets the `Model`, the `MaxTokens` value and the `Messages` list:

```csharp
using Anthropic;
using Anthropic.Models.Messages;

AnthropicClient client = new();

var response = await client.Messages.Create(new MessageCreateParams
{
    Model = "claude-opus-5-6",
    MaxTokens = 1024,
    Messages =
    [
        new UserMessageParam { Content = "Suggest five names for a desert merchant." },
    ],
});
```

Each user turn in `Messages` is a `UserMessageParam`, and the reply from `claude-opus-5-6` arrives as blocks in `response.Content`.